**How do I check whether Claude can pitch the same idea to different audiences?**

Use the versatility test from the "Testing the edges" exercise in Claude Academy's AI Fluency for K-12 Educators course. Choose a topic you know thoroughly and ask Claude to explain it three ways in a single response: for a 2nd grader, for a 7th grader, and for a new teacher. Read the three versions and judge whether each audience shift actually landed. Then push Claude on whichever part of your topic is trickiest to explain. Because you know the subject well, you will notice any errors right away, and a few notes will help you record what you found.